**How to Draft Section 6.3 of the NIH-FDA Protocol Template**

Section 6.3, "Measures to Minimize Bias: Randomization and Blinding," is part of the NIH-FDA Phase 2 and 3 clinical trial protocol template bundled with the clinical-trial-protocol skill in Anthropic's anthropics/healthcare repository. It describes randomization and blinding procedures where they apply to the study design. These steps follow the template's instructions.

1. **Describe group assignment.** Write a description or a table of how participants will be assigned to study groups. Stating the ratio between intervention and placebo groups is acceptable. Stop short of any specifics that could compromise randomization or blinding; the template says "DO NOT include details that might compromise these strategies."
2. **Link to the analysis.** When adaptive randomization or another method of covariate balancing/minimization is used, add a cross link to the methods of analysis in Section 9, Statistical Considerations. Design techniques for avoiding bias appear in the ICH Guidance for Industry E9 Statistical Principles for Clinical Trials.
3. **Set rules for the codes.** Discuss how randomization codes and blinding will be maintained, and give the timing and procedures for both planned and unplanned code breaking. State when unblinding may occur, who may unblind, and the criteria for breaking the study blind or a participant code. Cover the circumstances for unblinding one participant or everyone, such as serious adverse events, and name who receives reports of intentional and unintentional breaks.
4. **Identify known weaknesses.** Obvious effects of the intervention or control product can make blinding imperfect in some participants. Dry mouth, bradycardia, fever, injection site reactions and changes in laboratory data are the listed examples. Name such problems and describe any plans to assess their magnitude or manage them, such as assigning endpoint measurements to staff shielded from information that might reveal group assignment.